A grading agent that Mei built keeps failing at one step. The instructions it loads say to run `scripts/evaluate.py`, and the model has no idea which folder that path starts from. To save space, Mei had listed only names and descriptions for the model.

Her agent uses Agent Skills, and the missing piece is the `location` field in the skill catalog, the list of available skills shown to the model. `location` is the path to a skill's `SKILL.md` file, and it does two jobs. It lets the model activate a skill by reading that file, and it gives the model a base path for resolving relative references in the skill body. Mei can leave it out only if a dedicated activation tool returns the skill directory path in its result. Her agent has no such tool, so she adds `location` to every entry.